A removed git worktree doesn't stop a resume through `claude -p` or the Agent SDK. Claude Code keeps the session going, minus the isolation that the separate checkout provided, which matches its handling of an interactive resume. The signal is a stderr message with the `Notice:` prefix rather than `Error:`, worded either `Notice: the worktree <path> for this session no longer exists...` or with `was partly removed...`.